**Identity provider has no dynamic client registration. What do I register for Claude Desktop, and which redirect URI?**

Register a public OAuth client at the identity provider, of the native or desktop application type, with no secret. Give it this redirect URI:

```
http://127.0.0.1:53280/callback
```

Then, in the Enterprise Admin Console, set the managed MCP server's **OAuth** menu to **Bring your own client** and enter the client ID from your registration in **Client ID**. This setup covers providers that require a registered client but accept token requests without a secret. A provider that rejects token requests lacking the client secret needs more fields, and so do single-tenant Microsoft Entra apps and providers that publish no discovery document.